Why did the architecture notes in an automated code review ignore a login flaw that another part of the same review had found? A platform engineer is trying to explain this gap to his team. Anthropic's April 2026 article on multi-agent coordination patterns describes it as a weakness of the orchestrator-subagent pattern, where a lead agent dispatches work to subagents and combines their results. The orchestrator becomes an information bottleneck. When one subagent discovers something relevant to another's work, the information has to travel back through the orchestrator. In Anthropic's example, if the security subagent finds an authentication flaw that affects the architecture subagent's analysis, the orchestrator must recognize the dependency and route the information appropriately. After several such handoffs, critical details are often lost or summarized away.